Olu's wrapper script calls the MCP Inspector CLI without a TTY (an interactive terminal), and the browser never opens for OAuth sign-in. His colleague has the reverse complaint: every launch of the web client opens a browser she doesn't want.

One environment variable, `MCP_AUTO_OPEN_ENABLED`, controls browser auto-open. The web client, the CLI and the experimental `mcpdo` connection client read it. The TUI does not.

In the CLI, leaving it unset opens a browser only on a TTY, while `true` forces auto-open and lets interactive OAuth run without a TTY:

```bash
MCP_AUTO_OPEN_ENABLED=true mcp-inspector --cli --server-url https://api.example.com/mcp --transport http --method tools/list
```

In the web client, unset opens the UI at launch. The value `false` never opens a browser, so the colleague runs `MCP_AUTO_OPEN_ENABLED=false mcp-inspector`.